**Adaptive thinking triggers respond to prompting**

Adaptive thinking on Claude Sonnet 5 is on by default, and how often it triggers can be steered with instructions. Large or complex system prompts can cause the model to emit thinking blocks more often than wanted. Guidance like this can steer it toward fewer:

```text
Thinking adds latency and should only be used when it will meaningfully improve answer quality, typically for problems that require multistep reasoning. When in doubt, respond directly.
```

The effect of the change on performance should be measured.